Priya, a freelance front-end developer, inherited a client's dashboard whose buttons all used icons from Lucide. She needed a few more for a new settings screen, and mixing in a different style would have made the interface look uneven. Her question was whether a Claude plugin built around one company's library could still give her icons from the set already in use.

The Streamline Icons plugin can. Its listing in the Claude marketplace on claude.com says that, in addition to Streamline's own icons, illustrations, elements and emojis, it inserts assets from open-source sets like Lucide, Heroicons, Phosphor and Font Awesome. Those four are offered as examples of such sets. Because Lucide is among them, Priya could use the plugin, made by Streamline, to add matching icons, and the same would hold for a project built on Heroicons, Phosphor or Font Awesome.